A retired bus driver named Oksana wants help thinking up presents for her grandchildren, but she assumes she must first connect accounts or install something. She doesn't need to. Brainstorming gift ideas with Claude has no required context or setup: she can open a conversation, describe who she is shopping for, and get suggestions. Two additions are optional. Web Search lets Claude find specific products and check local store availability; in the new Claude experience there is no toggle for it, and Claude searches when that helps. The other is a pair of extensions for Claude for Desktop on a Mac, "Read and Write Apple Notes" and "Read and Send iMessages," which let Claude look through her notes and messages for hints. Oksana can skip both and begin by typing each grandchild's age and interests.